A developer is setting up an agent that cleans uploaded sales exports and writes summary files. He wants a sensible starting configuration and is unsure which built-in abilities to switch on.

The recommended setup for Claude Managed Agents is to enable the prebuilt tools through `agent_toolset_20260401`, disable `web_fetch` and `web_search`, and use `auto` as the toolset's permission policy:

```json
{
  "tools": [
    {
      "type": "agent_toolset_20260401",
      "default_config": { "enabled": true, "permission_policy": { "type": "auto" } },
      "configs": [
        { "name": "web_fetch", "enabled": false },
        { "name": "web_search", "enabled": false }
      ]
    }
  ]
}
```

His agent keeps bash and the file tools, which cover the cleaning work. A web tool gets turned on only when the job needs it. Should a later task require reading an exchange-rate page at a known URL, he would change `web_fetch` to `enabled: true`.